**We limited manual changes. Why did someone still edit a Bundle's repos by hand?**

*Our pipeline owns the repository lists for our Claude Tag Bundles. I assumed that limiting manual changes would freeze them so only the API could write. A colleague then changed one in claude.ai. Is that a bug?*

That's expected behavior. The repository lists of a Claude Tag Bundle (the write access list and the read-only list that give Claude GitHub access from Slack) can't be locked. People can edit them in claude.ai even when your organization limits manual changes.

Design your pipeline on the assumption that the live lists may differ from your stored copy. The Claude Tag API, a beta for Claude Enterprise organizations, can read both lists in one request, which lets you compare them with your version before you send an update.